A technical writer named Hana has been pasting wiki articles into her prompts by hand so that her agent can answer questions about them. She would prefer that the agent look articles up itself.

A custom tool fits. In the Claude Agent SDK workshop's Python code, a tool is defined by passing a name, a description and an input schema to the `@tool` decorator, placed on an async function that takes a dict and returns a dict:

```python
@tool(
    "search_knowledge_base",
    "Search the internal knowledge base for articles matching a query.",
    {"query": str},
)
async def search_knowledge_base(args: dict) -> dict:
    kb = _load("knowledge_base.json")
    query = args.get("query", "").lower()
    matches = [a for a in kb if query in a.get("title", "").lower()]
    return _text_result(f"Found {len(matches)} article(s): ...")
```

The function reads its input from the dict with `args.get("query", "")` and returns text through the workshop helper `_text_result(...)`. This version is the workshop's mock, in which `_load` reads a static JSON file.